**Which content belongs beside the chat**

A developer at a hiking-tour company has three ideas for Claude: a trail map that guides edit with Claude's help, a list of matched campsites they ask questions about, and a brochure preview that changes with each request. He wonders whether these should be small cards in the chat.

As MCP Apps, which are interactive interfaces shown inside Claude's conversation, all three suit the side panel. That placement keeps an app open beside the conversation on web and desktop. It fits documents, boards, and maps that the user and Claude work on together, like the trail map. It fits results the user refers to while asking follow-up questions, like the campsites. It also fits editors and previews that change as the conversation goes on, like the brochure. The side panel isn't available in every organization or conversation.